From a field station with a slow connection, Marta asks Claude Code to read a very long archive page. Data trickles in steadily, yet after five minutes the download fails with a deadline error.

She has reached the overall time limit of WebFetch, the Claude Code tool that downloads pages. In Claude Code v2.1.268 or later, the environment variable `CLAUDE_CODE_WEBFETCH_DEADLINE_MS` is the upper bound, in milliseconds, on how long WebFetch waits for a page to download, counting any redirects it follows. A download still incomplete at that point fails. The default is `300000`, or five minutes.

To allow fifteen minutes, Marta runs:

```bash
export CLAUDE_CODE_WEBFETCH_DEADLINE_MS=900000
claude
```

A value of `0` removes the limit altogether. Only plain digits count: a decimal or another spelling, such as `15m`, leaves the five-minute default in place.